Hundreds of thousands of AWS Trainium2 AI chips were to go into a single cluster that Anthropic and AWS were building together, according to Anthropic's announcement of December 3, 2024. The chips sit in Trn2 UltraServers, and those servers together form an EC2 UltraCluster. Anthropic gave the cluster's name as Project Rainier and spoke of it as a collaboration still under way on that date.